**`claude-security`, auto mode and `--model`**

`claude-security`, the Claude Security plugin's command for vulnerability scans from the shell, runs in Claude Code's auto mode and stops if auto mode isn't available. The fix depends on the cause. If your Claude Code model doesn't support auto mode, add `--model` with a model that does. For any other cause, run the scan in a Claude Code session.